**Prompt caching in Contextual Embeddings**

Prompt caching is what makes Contextual Embeddings practical in the Claude Cookbook contextual retrieval guide of September 13, 2024. The technique sends Claude a full document along with each of its chunks so that Claude can describe the chunk's place in the document. All chunks of the same document are processed sequentially. The request for the first chunk writes the full document to the cache and pays a small premium. Requests for subsequent chunks read the document from the cache, and those tokens are billed at a discount.